`pause_turn` is a stop reason that the Claude API can return while the web search tool is in use. A response with `stop_reason: "pause_turn"` means the API paused a long-running search turn. To continue, make a new request that includes the paused assistant message unchanged. One case differs: if the request enables Resumable Messages, which are in beta, the turn is continued with its resumption token.